**`/status` row for features that are turned off**

The `/status` command in Claude Code gained a new row in version 2.1.326. That row says when the user's provider, or an environment variable such as `DISABLE_TELEMETRY`, turns features off. A related improvement in the release concerns commands that are off because of the provider, the sign-in or such a variable: they now say why they are off, where they previously produced "Unknown command".